**`effort` sweep, then review: the opening moves for Claude Fable 5.2**

`effort` comes first when migrating to Claude Fable 5.2. Set it to `high` explicitly, even though `high` is the model's default on the Claude API, and run the evals at `medium` and `xhigh` too. The second step is reading everything carried over: system prompts, skills, agent files, memory files, notes and harness text. Practices designed for earlier models, such as standing instructions to delegate or lines telling the model to think less, get removed or tested during that read.